Adaptive thinking applies to a Claude Haiku 5.5 request in the Messages API even when the `thinking` field is absent. Switching it off takes an explicit value:

```json
"thinking": { "type": "disabled" }
```

This default affects code that never configured thinking on Claude Haiku 4.5. A Claude Haiku 5.5 response can open with thinking blocks, so the first content block is not reliably the answer. Response handling should look at each block's `type` field and ignore its position in the list.